**Q: Another team wants Claude to reach our APIs from their Slack channel, so I tried adding our authorization server a second time. Claude Tag told me "This token endpoint is already connected in the bundle". How do I get them access?**

Reuse what you already have. In Claude Tag's federated agent access, an authorization server has one connection, and that message tells you this server's connection already exists. Connecting it again isn't the route.

Claude uses an authorization server connection in the channels where its access bundle applies, within the limits for channels with guests and Slack Connect channels. So apply the existing bundle in the place where the other team needs the server; federated connections are managed on the **Connectors** tab. Keep in mind that any place you add to a bundle also gets everything else in that bundle.